# What your app knows after a failed Linked billing refresh

Linked billing, part of Claude Platform OAuth (a Beta Service whose endpoints and behavior can change), gives each linked customer an OAuth access token that bills only that customer. Your back end renews it by sending the customer's refresh token to `auth.claude.com`, and each refresh replaces the token you sent. A replaced token that shows up after 30 seconds gets `invalid_grant` and ends the connection. Every token is revoked, the customer shows as **Unlinked**, and nothing can bill them until they link again. A failure therefore has to be judged by what it tells you about the token.

**Known to be unused.** A connect timeout, or any failure to reach the server, means the token wasn't sent, so send it later. A `429` revoked nothing: wait at least as long as `retry-after` says, or back off if the header is absent. A `503` refusal, which has both a `retry-after` header and a top-level `"type": "error"`, is handled by waiting too. Other `4xx` answers, apart from `invalid_grant`, also revoked nothing and can be resent once fixed. For `invalid_client`, compare your client assertion (the JWT that authenticates your app) with the required claims. For `invalid_request`, correct the request.

**Possibly used, attempt over.** Any other `5xx`, or a network drop after the request went out, might hide a success. Send the token once more, immediately. It must arrive within 30 seconds of the replacement, a moment you can't observe, so measure from your first send and allow for travel time.

**Possibly still running.** A read timeout leaves the refresh possibly in progress. Don't resend. Stop refreshing that customer and link them again.